**Listing and removing Claude Tag Slack channels**

An organization can view its Claude Tag Slack channels with a GET to /v1/organizations/claude_tag/slack_channels, which the Anthropic Python SDK delivers as a `SyncPageCursor[BetaClaudeTagSlackChannel]`. Removing an entry is a DELETE to /v1/organizations/claude_tag/slack_channels/{id}, answered with a `BetaClaudeTagDeletedSlackChannel`. The beta methods behind these two requests are `list(**params)` and `delete(id)` on `client.beta.organization.claude_tag.slack_channels`.

```python
slack_channels = client.beta.organization.claude_tag.slack_channels
page = slack_channels.list(**params)
removed = slack_channels.delete(id)
```